**Why does Claude only find one of my sessions?**

*I have nine worktrees running Claude Code in terminals, plus two sessions in Claude Desktop, all the same project. Asked from Desktop, Claude reports just one other session. Why?*

When working across sessions in the Code tab, Claude sees only what the desktop app runs itself: local, SSH, and WSL sessions. Cloud sessions and sessions started from the terminal CLI or the VS Code extension aren't visible, even in worktrees of the same project. Since Claude never lists the session you're asking from, your two desktop sessions yield one result.

A separate feature, cross-session messaging, lets Claude message your other Claude Code sessions, terminal sessions included.